"Historical Metrics" is Sheet 4 of the historical workbook in Task 2 of Anthropic's initiating-coverage skill, and its values are calculated from the financial statements. It shows year-over-year (YoY) revenue growth and the gross, EBITDA, operating and net margins. Free cash flow is CFO - CapEx, where CFO is cash from operations, and FCF margin is also shown. ROIC is approximated as NOPAT / Invested Capital. The Debt/Equity ratio and the current ratio (Current Assets / Current Liabilities) round out the sheet.